**`items.scope` and `items.source` share one shape**

`items.scope` and `items.source` are two nested blocks in the `anthropic_beta_effective_spend_limits` data source of the Anthropic Terraform provider. Their nested schemas mirror each other. A variant that has a read-only attribute under `scope` has the same attribute under `source`, and a variant that lists nothing under one block lists nothing under the other.

```text
variant                items.scope      items.source
organization           (none)           (none)
organization_service   service          service
rbac_group             rbac_group_id    rbac_group_id
seat_tier              seat_tier        seat_tier
usage_tier             (none)           (none)
user                   user_id          user_id
workspace              workspace_id     workspace_id
```